Saving a user's state in a production Zoom Team Chat bot takes a single SQL statement that covers both new and existing users. The upsert inserts into `user_state` and switches to an update on a `user_id` conflict:

```sql
INSERT INTO user_state (user_id, state) VALUES ($1, $2) ON CONFLICT (user_id) DO UPDATE SET state = $2
```

The Zoom plugin for Claude uses this query in its Team Chat samples reference, inside the async `set(userId, state)` method of a `userState` object that also offers an async `get(userId)` for reading from the same table.